About 30 minutes after a grant or config fix merges, the symptom should be gone; a fix to a template gets one apply cycle. Missing either deadline is read as evidence that the hypothesis was wrong. The responder then restarts from the first checks, this time making sure the receiver's log is among them. These windows are example values in Anthropic's On-Call Kit, given in its deploy-rollout triage reference, which teams replace with their own content.